A reporting tool that must see all message batches, however many pages the Claude API splits them into, can leave page requests to the Anthropic C# SDK. It first makes the list call, `var page = await client.Messages.Batches.List(parameters);`, and then loops with `await foreach (var item in page.Paginate())`. Items arrive one by one through an `IAsyncEnumerable`, while further pages are fetched as needed. This approach is called auto-pagination, and `Paginate` is the method behind it.